A Claude API message thread that restarts after threshold compaction (beta) and has lost the whole conversation, with no error reported, may have been created from an empty summary. When compaction stops at its token trigger without writing a summary, the block it returns has nothing to carry forward, and the API silently disregards it. Requests sent with the `compact-2026-09-04` beta header fail with a 400 error in this situation instead. In both cases the thing to avoid is starting a thread from a `compaction` block with `null` in `content`.